Claude Sonnet 5.6 uses adaptive thinking, and that mode is always on. Adaptive means the model itself decides how much to think, steered by the effort parameter. Effort is therefore the developer's control over thinking depth, and on the Claude API its value is `medium` unless the request sets something else. This differs from extended thinking, the mode of earlier Claude models, in which a developer set a manual `budget_tokens` value.